Suppose an Agent Skill has thorough instructions in the body of its `SKILL.md` file, yet the agent never uses it. Those instructions cannot draw the agent in, because at startup an agent has loaded nothing from a skill except its name and a short summary. Unless that summary makes clear when the skill is useful, the agent has no signal to load it. The summary is the `description` field, and the whole job of triggering the skill rests on it.